**My Admin API key has read:plugins. I thought that would let me look at a sibling organization's plugin marketplace by passing its ID, but I get a 404. Why?**

Reading another organization is reserved for a narrow set of keys. On the Get Plugin Marketplace endpoint of the Claude Enterprise Plugins API, only a `read:org_audit` or `read:compliance_org_data` key created for all of a parent organization's linked organizations can use the `organization_id` query parameter to read a child of that parent.

Every other key, including one with just the `read:plugins` scope, may pass only its own organization's ID as `organization_id`. Naming a different organization returns a 404, which is the response you are seeing. For cross-organization reads of `GET /v1/organizations/plugin_marketplaces/{marketplace_id}`, use one of those parent-wide keys.